**A coworker told me any self-hosted Claude Managed Agents setup gets zero data retention. Did she have that right?**

Only partly, because she dropped a condition. The rule is that Claude Managed Agents, which is in beta, is not eligible for zero data retention (ZDR). The single stated exception is self-hosted Managed Agents under Legacy ZDR, and it has two parts: the deployment is self-hosted, and it is under Legacy ZDR. Running your own workers, the processes that claim sessions and run their tool calls, satisfies only the first part. A self-hosted deployment that isn't under Legacy ZDR falls under the general rule and is not eligible. Managed Agents sessions are stateful resources whose transcripts persist until you delete them.